# Questions and Answers on plugin-dev's Hook Patterns

These answers concern "Common Hook Patterns", a reference for Claude Code hooks in the hook-development skill of the plugin-dev plugin, found in anthropics/claude-plugins-official.

**Can several patterns share one configuration?**
Yes. The combined example gives multi-layered protection and automation. It holds four hooks: a PreToolUse prompt hook matching "Write|Edit" ("Validate file write safety"), another matching "Bash" ("Validate bash command safety"), a Stop prompt hook ("Verify tests run and build succeeded"), and a SessionStart command hook running `bash ${CLAUDE_PLUGIN_ROOT}/scripts/load-context.sh`.

**What does load-context.sh do?**
The example script opens with `cd "$CLAUDE_PROJECT_DIR" || exit 1` and then detects the project type. Finding package.json, it appends `export PROJECT_TYPE=nodejs` to `"$CLAUDE_ENV_FILE"`. Failing that, a Cargo.toml file causes `export PROJECT_TYPE=rust` to be appended instead.

**How does a script learn which file was edited?**
The example check-quality.sh, from the Code Quality Checks pattern, shows one way:

```bash
input=$(cat)
file_path=$(echo "$input" | jq -r '.tool_input.file_path')
```

It then runs `npx eslint "$file_path" 2>&1 || true`, but only when the name ends in .js or .ts.

**Can a matcher target MCP tools?**
The MCP Tool Monitoring pattern does so for Model Context Protocol tools, using the pattern "mcp__.*__delete.*" on a prompt-based PreToolUse hook. To protect against destructive MCP operations, its prompt asks whether the deletion is intentional, whether it can be undone and whether there are backups, and it says to return 'approve' only if safe. The combined example does not include this hook.